"Why does the system prompt now ban exclamation marks?" a teammate asks about a Claude-powered running-coach app. The developer remembers that the rule arrived during tuning last week but cannot recall the reasoning or what else changed with it.

Had the tuning used the eval hill-climbing loop for Claude apps (`/claude-api hillclimb`), the answer would be in that round's folder. A round directory like `v1/` holds the same outputs as `baseline/`, plus two files about the change itself:

```
v1/
  change.md
  change.patch
  results.jsonl  summary.json  traces/
```

`change.md` comes from the analyzer, which reads training-case transcripts and proposes the change. It states what changed that round and why. `change.patch` is the actual diff applied to the codebase. The first answers the teammate's question about motive, and the second shows exactly which lines were edited.